`agent`, `environment_id` and `async_tools` are the arguments in a minimal Python call that starts a Claude Managed Agents session. `agent` references an existing agent by type, ID and version, `environment_id` takes the ID of an existing environment, and `async_tools` is set to `{"type": "enabled"}`. The returned session object carries the fields `id` and `status`.

```python
# agent and environment were created beforehand
session = client.beta.sessions.create(
    agent={"type": "agent", "id": agent.id, "version": agent.version},
    environment_id=environment.id,
    async_tools={"type": "enabled"},
)
print(session.id, session.status)
```